**`bundle_limit_exceeded` in the Claude Tag organization API (beta)**

The error code `bundle_limit_exceeded` tells a caller of Anthropic's beta Claude Tag organization API that the organization has reached the limit on Bundles. A Bundle is the Claude Tag resource that holds Bundle Domains and grants access to repositories. The HTTP status is 400, and `details` is a `BetaBundleLimitExceededErrorDetails` object whose `error_code` field repeats the same string.

```
details: BetaBundleLimitExceededErrorDetails
  error_code: "bundle_limit_exceeded"
```